Cancellation on the Model Context Protocol (MCP) Streamable HTTP transport, revision 2026-07-28, is signaled by closing a request's Server-Sent Events (SSE) response stream. The server MUST treat that close as cancellation of the request. Since every request has its own response stream, the disconnect points to exactly one request. The server SHOULD stop work on it as soon as practical and MUST NOT send any further messages for it. No `notifications/cancelled` message is expected here, because that notification is used only on the stdio transport.